`order_and_referring`, `revoked_providers`, `opt_out` and `owners_*` are provider-status tables that the anthropics/healthcare fraud-detection skill pulls from the data.cms.gov DCAT catalog, using the fetch kind `cms-catalog`. The first lists providers eligible to order or refer, updates weekly and feeds detector D9. Revoked Medicare suppliers fill `revoked_providers`, a monthly table for D10. Opt-out affidavits fill `opt_out`, quarterly, for D14. The `owners_*` tables record facility ownership for HHAs, hospices, SNFs and hospitals, update monthly and feed D18.